# Briefing: The Ecosystem Behind Claude's Enterprise-Managed Auth

**Subject.** Enterprise-managed auth lets admins provision Claude's connectors through an identity provider. Anthropic describes it as the first implementation of the Enterprise-Managed Authorization extension to the Model Context Protocol (MCP), the protocol on which these connectors are built.

**Structure.** The feature works across three groups, each with its own role. The names below reflect the launch on June 18, 2026.

*Identity providers* govern access. Okta was supported at launch, and Anthropic said more identity providers were coming soon.

*MCP providers* support the standard. On launch day these were Asana, Atlassian, Canva, Figma, Granola, Linear, and Supabase, with Slack marked as coming soon at that time.

*Claude customers* deploy managed connections across their teams. HubSpot, Ramp, and Webflow were among the organizations Anthropic named as rolling the feature out.

**Role of the open standard.** The launch lists are not closed. Since the feature rests on an open standard, any connector can support it, and that includes custom connectors built by a company's own teams. Anthropic says they all work the same way for every Claude customer.

**Route to participation.** Both provider groups join by the same means. Any identity provider or MCP provider can add support for enterprise-managed auth by implementing the open extension to the MCP authorization spec.